**I'm new to this and a bit nervous. A colleague told me that the Pinterest Ads by Markifact plugin for Claude can only make plain image ads, and that it pushes them through without asking. Did she get that right?**

She is mistaken on both points, going by the plugin's listing in the Claude marketplace. Pinterest Ads by Markifact uses Markifact's Pinterest Ads MCP, the component that does the building, and the listing names three ad formats: image, video and carousel. It also builds campaigns and ad groups, not just the ads themselves. On the second worry, the listing says, "Every change waits for your approval." A new campaign, ad group or carousel ad is therefore held until you approve it.